On Monday morning a product manager hears that some users of her travel app hit problems over the weekend. She has no details. She wants to ask what failed and how the app was performing, and her team also tracks issues in Sentry.

The observability feature of the Expo connector, listed on the Claude marketplace, addresses this. Observability means being able to see what software is doing while it runs. Through Expo Observe, the connector queries five kinds of data: errors, metrics, traces, sessions and events. It also reads Sentry issues.

The listing's own words are: "query errors, metrics, traces, sessions, and events with Expo Observe. Read Sentry issues." With the Expo connector added to Claude, both the Expo Observe data and the Sentry issues are within the agent's reach when she asks about the weekend.